Reviewing a pull request for a weather-station dashboard tester, an engineer sees three tools and only one beta value. The agent, on Claude Opus 4.7, clicks through the dashboard, restarts it from a shell and edits its settings file. The reviewer asks whether two headers were forgotten.

None are missing. The screen control comes from `computer_20251124`, an earlier, beta version of Claude's computer use tool, and it requires `computer-use-2025-11-24` on every request. The bash tool and text editor tool in the same request need no such header; the computer use tool alone does. The same holds for the other earlier version, `computer_20250124`, with its own header.

The reviewer also wants to check the tool entry's fields, such as `display_width_px`. Parameters for both `computer_20251124` and `computer_20250124` are documented in the beta Messages API reference.